**Q: What was the Extended event in Tokyo that came with Code with Claude, and who was it for?**

Code with Claude: Extended Tokyo was scheduled for 11 June 2026 in Tokyo. Anthropic set it up as a second event alongside Code with Claude, its event for people building with AI, and reserved it just for independent developers and early-stage founders. Three kinds of content were on offer: founder stories, builder deep-dives, and laptops-open workshops from Anthropic's Applied AI team. The published schedule ran from check-in and breakfast at 08:30 through a closing reception listed for 15:45 to 18:00.